**Lecture notes: reading the product-by-API grid for Claude spend data**

The Claude product that an organization uses determines which usage and cost APIs it can call and which key each call takes. The grid has two product columns and three API rows.

| API | Claude Console (Claude Platform) | Claude Enterprise (claude.ai) |
| --- | --- | --- |
| Usage and Cost Analytics API (beta) | Admin API key or another Admin API credential | Analytics API key |
| Usage and Cost API (legacy) | Admin API key or another Admin API credential | Not available |
| Claude Enterprise Analytics API cost and usage endpoints (legacy) | Not available | Analytics API key |

*Read by row.* Only the beta row is filled in for both products. The two legacy rows mirror each other: one serves Console organizations alone, and the other serves Enterprise organizations alone.

*Read by column.* The credential follows the product. Every usable Console cell asks for an Admin API credential, and every usable Enterprise cell asks for an Analytics API key. For a Claude Enterprise parent organization there is no alternative to that key, since the parent is absent from Claude Console and has no Admin API keys.

*Two cases the grid doesn't show.* First, under Centralized Management, an API key created at the parent organization level with the `read:analytics` scope can also pull usage and cost for the parent's child organizations into a single report. That report comes from the Usage and Cost Analytics API. Second, Claude Platform on AWS uses the Usage and Cost Analytics API in place of the legacy Usage and Cost API.